**Halfway through a turn, server-side compaction summarized my agent's context. I expected Claude's task budget to refill. It shouldn't have?**

No refill happens. With task budgets (Claude API beta, header `task-budgets-2026-03-13`, models such as `claude-opus-5-6`), the budget belongs to one agentic turn: everything Claude does in response to a user message without tool results. Server-side compaction during that turn does not reset it, so tokens the turn consumed before the compaction still count.

Tokens from before the turn are treated differently. They do not count, even when a compaction at the start of a turn summarizes them. One limit applies today: that exclusion covers only the budget carried across a server-side compaction. History from earlier turns still counts while it remains in the context.